**Q: If anyone can see my Linked billing client ID, what stops them from impersonating my app?**

The client assertion does. In Linked billing (beta), the client ID is public by design: it travels on every request to `auth.claude.com`, Anthropic's authorization server, including the redirect that takes a customer to the approval page. It names the app without proving anything.

Proof comes from your back end, which sends a client assertion, a short-lived JWT that your own identity provider issues to it. That token is what you need to protect. Anyone who intercepts a client assertion can use it until it expires, so keep its lifetime short.